Leaders in technology, engineering, and finance who are deciding where agentic coding (work done with coding agents such as Claude Code) fits in their organization, and what to measure while adopting it, are the intended readers of a study that Anthropic sponsored. That study examined Claude Code at four U.S. organizations and is called the IDC Business Value Solution Brief for Claude Code.